Claude for Work and the Anthropic API are examples of Anthropic's commercial products. The consumer rules on deleting conversations, written for plans such as Claude Free, Pro and Max, do not cover them. Anthropic documents data deletion for commercial products separately, so a customer of Claude for Work or the API should consult that commercial documentation to learn how deletion applies to their data.